Extended thinking featured in two rounds of model launches on the Claude Platform between February and May 2025. The later round, on May 22, 2025, brought a pair of models with that capability: Claude Opus 4 and Claude Sonnet 4. The earlier round, on February 24, 2025, brought a single model able to answer almost instantly or display its thinking step by step, and its name was Claude Sonnet 3.7.